**Briefing for a backend engineer joining a Zoom App project**

A Zoom App has a frontend that loads in the Zoom client's embedded browser and a backend that handles OAuth, REST API calls and business logic. According to the Zoom Apps architecture guide in the zoom-apps-sdk skill of the Zoom plugin (anthropics/knowledge-work-plugins repository), such an app gets data through three layers: contextual, through SDK APIs; server-side, through the REST API called from the backend; and header, through `X-Zoom-App-Context`.

The header layer is worth learning early. When Zoom loads the frontend, it sends the encrypted `X-Zoom-App-Context` HTTP header, which holds the user's identity and the meeting context. The credential for this layer is the app's client secret. The guide's Express middleware shows where the secret goes; `decryptContext` is the guide's helper, which derives a key from a SHA-256 hash of the secret, decrypts the header with `aes-256-gcm` and parses the result as JSON:

```javascript
app.use((req, res, next) => {
  const contextHeader = req.headers['x-zoom-app-context'];
  if (contextHeader) {
    req.zoomContext = decryptContext(contextHeader, process.env.ZOOM_APP_CLIENT_SECRET);
  }
  next();
});
```

The client secret covers user identity and meeting context. Broader data, such as users, meetings and recordings from the full Zoom API, comes through the server-side layer and calls for OAuth tokens.

One setting lives outside the code. The domain allowlist, the set of domains from which the Zoom client is permitted to load URLs, is edited in Marketplace: open Your App, then Feature, then Zoom App, then Add Allow List.